Samir keeps a folder of formatting helpers that sits beside all his projects, and he usually pulls in a package or two by name. He wants to reuse both habits in an add-on he is writing for Claude Code.

That add-on is a mod, a Claude Code plugin whose JavaScript or TypeScript functions run on events (v2.1.287 or later), and its imports are restricted so that static analysis can find every hook and call. A mod may import only from files inside the plugin directory, by relative path. A bare import, meaning one by package name, is allowed in a single case: `claude-code`, for types and a few helpers.

Samir therefore copies the helper he needs into the plugin directory and refers to it by relative path:

```javascript
import { name } from './file.js'
```

He then runs `claude plugin validate` on the mod's directory to check the result.